*We hit limits more often since enabling async tools in Claude Managed Agents. Did the values shrink?*

The values are the same. Async tools (beta, header `managed-agents-2026-04-01`) don't change the value of any limit, with one exception: the time limit for a call that becomes an MCP Task.

The span over which usage adds up is the thing to check. The limits on a script's output and on its calls' results count over the script's whole life, so a long-lived script accumulates against them from start to finish. Turns work similarly. Unless a stop ends it, a turn lasts until no script is open, and a message that the agent reads before then continues the turn. The limits on a turn keep counting across all of those messages.